An academic investigator has not yet chosen the software her sites will use to enter study data, and she worries this will hold up the protocol draft. She is working with the clinical-trial-protocol skill from Anthropic's anthropics/life-sciences GitHub repository.

The undecided choice can be written in as it stands. For electronic data capture in Section 10.9, the skill tells Claude to name the electronic case report form (eCRF) system, giving "Medidata Rave" and "REDCap" as examples, or to state "TBD". Sites reach the system through a secure web browser, with role-based access control and unique usernames and passwords.

Timelines are left as placeholders, written as [X] days. The example values are data entry within 3-5 business days of a visit and responses to data queries within 5 business days. These are examples only, so the figures for her study still have to be filled in.